A general counsel spends Monday planning the company's first hires in Portugal with Claude, then gets pulled onto other work for two weeks. He wonders whether the to-do list will still exist when he returns.

It will, because the international-expansion skill in the employment-legal plugin of Anthropic's claude-for-legal repository saves that list to disk. Step 5 of the skill tells Claude to write a new expansion tracker file at this path:

```
~/.claude/plugins/config/claude-for-legal/employment-legal/expansion-[country-slug].yaml
```

The `[country-slug]` part is the country name in lowercase, hyphenated form. The file holds all open items identified in Steps 2-4, which are the framing of EOR (employer of record) versus entity, the questions for each internal function, and the briefing request for outside counsel. The tracker persists across sessions, so the project can keep moving after the first conversation ends.